**The signing string `aws:amz:us-west-2:bedrock`**

`aws:amz:us-west-2:bedrock` is the value passed to cURL's `--aws-sigv4` flag to sign a Claude request for Amazon Bedrock's `bedrock-runtime` endpoint in `us-west-2`. The `-u` flag supplies the access key ID and secret access key joined by a colon, and two headers add the session token and the content type:

```bash
curl https://bedrock-runtime.us-west-2.amazonaws.com/model/global.anthropic.claude-opus-5-6/invoke \
  --aws-sigv4 "aws:amz:us-west-2:bedrock" \
  -u "$AWS_ACCESS_KEY_ID:$AWS_SECRET_ACCESS_KEY" \
  -H "x-amz-security-token: $AWS_SESSION_TOKEN" \
  -H "content-type: application/json" \
  -d '{
    "anthropic_version": "bedrock-2023-05-31",
    "max_tokens": 1024,
    "messages": [{"role": "user", "content": "Hello, world"}]
  }'
```